**An `artifacts` entry has two identifiers. I've been storing the `claude_artifact_...` one because it never changes. Is that enough to download later?**

Store the other one too. A chat message in the Claude Enterprise Compliance API lists an artifact like this:

```json
{
  "id": "claude_artifact_01HqRsTuVwXyZa2BcDeFgH4J",
  "version_id": "claude_artifact_version_01KmNpQrSt3UvWxYz5AbCdEfG",
  "title": "Dashboard Requirements Draft",
  "artifact_type": "text/markdown"
}
```

The `id` is stable across revisions, which makes it useful for grouping them, but it is not the value the download calls take. Both Download artifact content and Get artifact metadata expect the `version_id`, read from an entry in an assistant message's `artifacts` array. Every new version of the artifact receives its own `version_id`, so a document Claude revised in three separate turns has a distinct identifier to pass for each revision.